**Accept terms** is the button that gives an organization access to Enterprise Frontier Safeguards (EFS), a beta on Claude Platform. An Organization Admin finds it on the **Enterprise Frontier Safeguards** card of the Claude Console's Programs page, at platform.claude.com/settings/programs. When it's missing there, sign in to the Verification Portal at portal.anthropic.com, select your organization, and click **Accept terms**. An organization with access sees **Configure** for EFS on the Programs page. Accepting also turns on the Compliance API.